`WIDTH` and `HEIGHT` are the environment variables that set the screen size in the Anthropic Computer Use Demo, the Docker container in which Claude controls a desktop. They are passed with `-e` flags like the other container settings. The example in the demo's README requests a 1920 by 1080 screen:

```bash
docker run \
    -e ANTHROPIC_API_KEY=$ANTHROPIC_API_KEY \
    -v $HOME/.anthropic:/home/computeruse/.anthropic \
    -p 5900:5900 \
    -p 8501:8501 \
    -p 6080:6080 \
    -p 8080:8080 \
    -e WIDTH=1920 \
    -e HEIGHT=1080 \
    -it ghcr.io/anthropics/anthropic-quickstarts:computer-use-demo-latest
```